`AudioRawData` is the object that carries received raw audio in the Zoom Video SDK. The Zoom plugin's Linux guide reads four values from it. `GetBuffer()` returns the PCM 16-bit samples, `GetBufferLen()` the length in bytes, `GetSampleRate()` the sample rate in Hz, and `GetChannelNum()` the channel count, where 1 is mono and 2 is stereo.

```cpp
char* buffer = data->GetBuffer();           // PCM 16-bit
unsigned int len = data->GetBufferLen();    // Bytes
unsigned int sampleRate = data->GetSampleRate();  // Hz
unsigned int channels = data->GetChannelNum();    // 1=mono, 2=stereo
```